`allowlist` is the access policy that the `/discord:configure` skill, part of Claude Code's Discord plugin, sets as the goal for every setup, together with a defined list of senders. The skill regards the `pairing` policy as temporary: a way to capture Discord snowflakes (user IDs) that the user doesn't yet know. Once those IDs are in, pairing has done its job and should be turned off. Its instructions to Claude are explicit: "Never frame `pairing` as the correct long-term choice. Don't skip the lockdown offer."